**The approval page asked our customer for a "monthly spend limit." Isn't that the same Monthly spend limit they already set for their Claude organization?**

They are separate settings with similar names. In Linked billing (beta on the Claude API), where your app bills usage to a customer's Claude organization, the approval page's "monthly spend limit" is your app's spend cap: an amount in US dollars that limits what your app can bill that customer each month.

The organization's **Monthly spend limit** is set under [Spend limits](https://platform.claude.com/spending/spend-limits) and limits all of the organization's usage, not only your app's share. Your app's cap can be higher than the organization's limit. Either one can refuse requests that you bill to the customer, with the error `linked_organization_spend_limit_reached`.